Fix is the fourth of five steps in `/claude-api preserved-thinking-migration`, the Claude Code `claude-api` skill subcommand that deals with history edits invalidating Claude API `thinking` blocks. It takes each prefix edit, that is, a change your code makes to the `system` prompt, `tools`, or earlier messages, and replaces it with the matching pattern from "Change tools or instructions without failing the prefix check". A new measurement of lost `thinking` blocks follows every individual fix.